Companies holding both a Business Associate Agreement (BAA) and Legacy Zero Data Retention (ZDR) must not answer **No** to the Verification Portal's question about protected health information (PHI) for their current organization, because PHI might already be in it. Outside that case, a linked organization that processes no PHI but lacks Enterprise Frontier Safeguards access (beta, Claude Platform) needs that question answered. Your account team can help if the question or its control is missing. The control, at the end of the portal's **Enterprise Frontier Safeguards** page, is **Change**.